A release manager at a bank faces two requests. The business wants to see how an agent performs on real work without letting it decide anything, and the developers want to ship updates without breaking behavior that already works.

Anthropic's article "Don't let infrastructure slow down your agent build" describes two components of its production-ready stack that fit. An evaluation harness runs every task through the agent, grades the results and reports a score. It can also gate each release and score the agent in shadow mode, where the agent runs alongside the human process without making real decisions. That covers the first request.

An agent release CI/CD pipeline covers the second. It runs newly tagged versions of the agent against regression eval sets before release and promotes only agents that pass the thresholds the team is comfortable with.